**Compliance API: which activity types show a GitHub account being connected to or disconnected from our Claude organization?**

Look for two types. `github_app_installation_linked` marks a link, and `github_app_installation_unlinked` marks an unlink. These Compliance API activity types apply on Claude Enterprise plans.

The links in question are made through the Claude GitHub App, and Claude Code, Claude Tag, and Claude Security share them. For the current list of linked GitHub organizations, someone with an Owner role or the Claude Ship Admin permission can open **Organization settings > Git providers** at claude.ai/admin-settings/source-control.